# Check function or emit-only? Choosing how to back an MCP event type

A server author who implements the MCP Events extension (SEP-3415, Final, created 2026-10-05) has two ways to supply events. The non-normative server SDK guidance bases the choice on one question: does the upstream system offer a durable cursor, meaning a lasting position from which changes can be read?

**The upstream has a durable cursor.** Gmail's `historyId`, Kubernetes' `resourceVersion`, Stripe's `/v1/events` and a Kafka offset are the named examples. Authors SHOULD prefer a check function, which queries the upstream directly for changes since a cursor. The upstream's cursor then serves as the MCP cursor, so a client using `events/poll` continues across a server restart with no gaps.

**The upstream only pushes.** When events arrive by webhook, WebSocket or message bus and no cursor-addressable feed exists, there is no meaningful check function to write. In the example Python SDK, the author passes `emit_only=True` to `@server.event(...)`, next to `name`, `description`, `input_schema` and `payload_schema`, on a class with no check function. A handler such as `on_pagerduty_webhook` calls `server.emit(Event(name="incident.created", data={...}))` for each upstream event, and the SDK answers polls from its ring buffer.

| | Check function on a durable cursor | Emit-only |
| - | - | - |
| Poll reads from | The upstream | The SDK's ring buffer |
| MCP cursor | The upstream cursor | A buffer-local sequence number, scoped to the process |
| After a server restart | Poll resumes without gaps | All cursors are invalid, and clients receive `truncated: true` with a fresh cursor |

Emit-only types cannot recover events emitted while the server was down. That limit matches what push-only upstreams themselves guarantee, and it keeps the implementation to a single `emit()` call per upstream event.